Running structured outputs at `medium` or `low` effort on Claude Sonnet 5.5 carries a small chance that the model's thinking runs on until the token limit is hit, something almost never seen at `high` or above. A validator that only checks whether the JSON parses can accept such a response. The dependable signal is the reason the response ended. When `stop_reason` equals `"max_tokens"`, discard the result regardless of its content and send the request again.